Neither the Claude Opus 5 System Card nor the Claude Opus 5.5 System Card is shared with another model. The first gives detailed documentation of Claude Opus 5 and is at https://www.anthropic.com/claude-opus-5-system-card. The second documents Claude Opus 5.5 in detail and is at https://www.anthropic.com/claude-opus-5-5-system-card. In the second URL, the version 5.5 is written with a hyphen, as `5-5`.